**Migration checklist: moving a Claude agent with thinking to another platform**

A team runs a trip-planning agent on the Claude API and plans to serve it through Microsoft Foundry. The stored conversations contain thinking blocks, the response parts that carry Claude's reasoning from before each answer. The checklist below covers what happens to them.

- [ ] **Confirm that the destination has the feature.** Thinking is stable on Microsoft Foundry. It has the same status on the Claude API, Claude Platform on AWS, Amazon Bedrock, Amazon Bedrock (bedrock-runtime), and Claude Models on Google Cloud in both the Anthropic managed and the Google managed form.

- [ ] **Copy the thinking blocks exactly.** Sending blocks to a different platform or a different model is allowed, and they should arrive unchanged. The migration script should not trim or rewrite them.

- [ ] **Skip the filter for unreadable blocks.** If the model on the other side can't read a block, the API discards it, and the dropped block isn't billed. A switch may therefore lose earlier reasoning, since only some switches keep it.

- [ ] **Preserve blocks inside tool loops.** While the agent is calling a tool, such as a flight search, and returning results to Claude, storing the thinking blocks and sending them back is mandatory.

- [ ] **Keep returning blocks on other turns.** Outside a tool loop this is advised and not required. The benefit goes to models that retain earlier blocks, because those models draw on that reasoning in later turns.